**Q: I'm new to this, so maybe I have it wrong. Claude Opus 5.5 refused something, Claude Opus 5 answered as the fallback, and later my app goes back to Opus 5.5. I figured reasoning never carries across models, so is it all lost?**

Direction matters here. Going out, Claude Opus 5 can't read the thinking of Claude Opus 5.5, because no permitted fallback model reads the thinking of the model that declined. Coming back is different: the originally requested model reads both models' thinking, its own and the fallback's. Thinking here means the model's reasoning, carried in `thinking` and `redacted_thinking` blocks.

One exception applies. Some model pairs work only on certain cloud platforms, which the Preserved thinking page lists, so check your pair and platform there. The standing advice for the Claude API is still to keep later turns on the model that answered.